Suppose an organization wants everyone who uses Claude Code on its machines to have the same skill, meaning the same `SKILL.md` instructions for Claude, without each person copying it over. It can place the folder at `.claude/skills/<skill-name>/SKILL.md` within the managed settings directory and deploy that to the machines. Every user of a machine that received the deployment then gets the skill. Claude Code calls this the enterprise location.